**How can I see which service accounts have been added to one of our Claude API workspaces?**

Call the List Service Account Workspace Members endpoint of the Claude API. It is a GET request with the workspace's ID in the path:

```
GET /v1/organizations/workspaces/{workspace_id}/service_accounts
```

Replace `workspace_id`, the endpoint's only path parameter, with the ID of the workspace you want to inspect. The response lists the service accounts that are members of that workspace. Authenticate with an OAuth access token that has the `org:admin` scope, because Admin API keys are not accepted. The list also has gaps by design: the implicit default-workspace membership is not shown, and memberships of archived service accounts are left out.